**`CLAUDE_CODE_DISABLE_RESPONSE_COMPRESSION` in Claude Code**

`CLAUDE_CODE_DISABLE_RESPONSE_COMPRESSION` set to `1` makes Claude Code ask for model responses without compression. It is meant for a proxy that leaves compressed responses unfinished. The variable is not recommended for self-hosted runners or for Remote Control. Claude Code ignores it when it appears in project or local settings, and it exists only in Claude Code v2.1.331 or later.

```bash
export CLAUDE_CODE_DISABLE_RESPONSE_COMPRESSION=1
claude
```